**Decision guide: memory, channel instructions, or a setting in Claude Tag?**

What you tell Claude Tag in a channel goes either to memory (notes Claude writes on its own or when asked) or to channel instructions (rules a person writes on purpose). Memory is advisory. Instructions are read in every new thread and take precedence over memory. Some requirements belong in neither. Three questions sort them.

**Must this never happen, under any circumstances?** Use a setting or an access control. Channel instructions are guidance that Claude follows closely, but they are not a hard lock, so a sentence is the wrong tool for an absolute prohibition.

**Must it hold in every thread?** Write it into the channel instructions. Good candidates include:

- the channel's purpose
- what Claude should pick up without being tagged, and when to reply
- tone and length
- which sources to answer from
- where to file things
- who to escalate to

**Is it context picked up along the way, or a rule still on trial?** Leave it in memory. Preferences, conventions, owners, and corrections fit there. Memory can also carry a rule, with a looser hold than instructions have. Say "keep replies under six lines" in the channel, and Claude saves it and follows it.

Formatting and voice rules can live in either place, so maturity decides. A rule you are still trying out stays in memory. After it has proven itself, move it to the channel instructions. Someone without edit access to the instructions should ask whoever manages Claude Tag for the channel to promote the rule.